Before writing an internal guide, a training coordinator needs to know which ways of using Claude's coding and work tools fall inside her organization's agreement with Anthropic and which fall outside it. Her organization is on a HIPAA-ready Claude Enterprise plan.

Anthropic's business associate agreement (BAA) can cover two things for local use: Claude Code (local mode) and Claude Cowork (local mode), meaning the tools running on a member's own computer. That coverage holds on the conditions Anthropic sets out in its article.

According to Anthropic, these aren't covered: cloud sessions, IDE extensions, beta features, connectors, MCP servers, plugins, and skills. Her guide can list the two local modes as covered and those seven items as excluded. The coverage is available on request, once the Anthropic account team makes the HIPAA configuration available and the Primary Owner applies it.